**Q: Justworks MCP server for Claude: which tools for payroll?**

Four of the tools (named operations) in the Justworks Official MCP Server concern payroll:

- `list_payrolls`
- `list_paystubs_by_payroll_id`
- `get_paystub_by_id`
- `list_fees_by_payroll_id`

As the names show, `list_payrolls` lists payrolls, while `list_paystubs_by_payroll_id` and `list_fees_by_payroll_id` list paystubs and fees by a payroll's ID. The tool `get_paystub_by_id` gets a paystub by its ID. The server is a Claude marketplace listing that connects a Justworks account to Claude, and its description includes payroll history and paystubs among the records that HR admins can access.